Limited preservation is Anthropic's practice of keeping specific records under Anthropic-managed encryption instead of under a customer-managed encryption key (CMEK), in narrow cases. Two conditions govern it: a human reviewer must make an explicit decision to preserve, and the preservation follows Anthropic's retention policy for commercial data. CSAM screening is the exception; these conditions apply to preservation outside of it.